`nodeLocalCache` is the `gke.dns` value for installing the `cma-sandboxes` Helm chart (Claude Managed Agents, beta) on a GKE cluster that uses kube-dns with NodeLocal DNSCache, the default on new Standard clusters. It is paired with `kubeDnsUpstreamIP` in `cma-values.yaml`:

```yaml
gke: {dns: nodeLocalCache, kubeDnsUpstreamIP: <address>}
```

This command prints the address:

```bash
kubectl -n kube-system get svc kube-dns-upstream -o jsonpath='{.spec.clusterIP}'
```

A kube-dns cluster has the cache if `kubectl -n kube-system get pods` lists `node-local-dns` pods.